In Anthropic's Small Business plugin, the inventory-planner skill instructs Claude to ask for the as-of date of the stock count, which is the day the count was taken. The skill describes a stale count as "the most common silent error here." An exported CSV file almost never contains that date, and according to the skill, having it separates a stockout date that is right from one that is two weeks late.